**Q: Every time I use AI for my social posts and work emails, the result sounds nothing like me. I assumed you just have to accept whatever style the thing spits out. Is Claude any different?**

You don't have to accept the first style you get. Claude, Anthropic's AI assistant, is designed to be steerable and collaborative, meaning that it takes direction on personality, tone and behavior. When you write social media posts, professional emails or complex reports with Claude, tell it how you want the piece to sound, read the draft, and ask for changes. You could request a warmer tone in an email or a different order for the parts of a report. The two of you iterate on structure and clarity until your own voice comes through.